**I'd like an audit script to fire whenever Claude Code edits a file, for everyone in the company. Is there a special hook syntax for that?**

No special syntax is needed. Hooks in server-managed settings (Claude for Teams and Claude for Enterprise plans) use the same format as in Claude Code's `settings.json`. This configuration runs an audit script after `Edit` and `Write` tool calls across the organization:

```json
{
  "hooks": {
    "PostToolUse": [
      {
        "matcher": "Edit|Write",
        "hooks": [
          { "type": "command", "command": "/usr/local/bin/audit-edit.sh" }
        ]
      }
    ]
  }
}
```

An Owner enters it under **Organization settings > Claude Code > Managed settings** in the claude.ai console. Expect a step on the developer side: hooks execute shell commands, so users approve them first when Claude Code asks for approval.